**Something seems to be screening what my browser returns to Claude. What is it, and what happens when it fires?**

When you use the browser use tool (`browser_toolset_20260801`), classifiers automatically scan what the browser sends back, such as page text or screenshots. They look for potential prompt injections, meaning page content written to manipulate the model. On a hit, they steer the model (for example `claude-opus-5-5` or another supported model) to check whether the instruction really came from you before acting on it.

This layer sits on top of Anthropic's training of the model to resist injections, and your own precautions, such as isolation and human confirmation, remain important. It doesn't suit every use case, for example one with no human in the loop. To opt out, contact support at https://support.claude.com/en/.